After adding an automatic retry loop, the developer of a real-estate listing writer sees higher charges, repeated tool activity, and a preview pane where a broken attempt's text sits above the new text.

All three symptoms match how Resumable Messages works. It is a Claude Platform beta, enabled with the header `resumption-2026-10-08`, in which a resuming request sends a token to carry on an unfinished turn. Sending a failed resuming request again with the same token is a valid fix, but every retry the API serves is billed. Each served retry also generates new output, and server tools can run another time.

The preview problem is the application's to fix. When a stream fails, the new output it produced has to be removed from the display, because the retry will write output of its own.